Property listings at a real estate startup are written by a C# service that calls Claude from a dozen places in the code. All of those calls should carry the same workspace id, and the developer has no wish to touch each call site.

One setting at construction time covers them. In the Anthropic C# SDK, `ClientOptions.ExtraHeaders` takes a dictionary of HTTP header names and values, and the client sends those headers on every request it makes. The options object is passed to the `AnthropicClient` constructor, with `Anthropic.Core` among the imports.

```csharp
using System.Collections.Generic;
using Anthropic;
using Anthropic.Core;

AnthropicClient client = new(new ClientOptions
{
    ExtraHeaders = new Dictionary<string, string> { ["anthropic-workspace-id"] = "wrkspc_..." },
});
```

Any Claude API request sent through this `client` includes `anthropic-workspace-id`. The property belongs on `ClientOptions`: `new AnthropicClient { ExtraHeaders = ... }` doesn't compile.